**Claude Sonnet 5 seems to reason before answering even though I never asked it to. Why, and can I influence how deep it goes?**

That is adaptive thinking, which Claude Sonnet 5 has on by default. In this mode the model itself decides how much to think about a request.

Your control is the `effort` parameter, which steers the depth of that thinking. When you leave it unset, Claude Sonnet 5 runs at `high`, and that default holds on the Claude API and in Claude Code alike. You are not tied to one setting across a whole product. Choose a level per workload: a service that rewrites email subject lines and a service that debugs database queries can each have their own effort level.